Errors & Corrections is one of the summary headings in the session memory prompt of the Claude Cookbook's "Session memory compaction" recipe for Python. Claude uses it to note problems and their resolutions, approaches that failed so they are not tried again, and corrections from the user. Corrections are to be captured verbatim because they represent learned preferences. Part of the prompt's wording:

```text
## Errors & Corrections
- Problems encountered and how they were resolved
- Approaches that failed (so they aren't retried)
- User corrections: "don't do X", "actually I meant Y", "that's wrong because..."
```